A developer maintaining a code-review bot notices that the tunnel proxy's certificate is replaced every time the release pipeline runs, even when the current one is only two days old. He starts writing a date check to guard the step.

The behavior comes from a default in MCP tunnels on Claude Platform (research preview). The `setup renew-cert` command, which issues a new server certificate signed by the stored CA, has a `--renew-before` flag whose default is `0`, meaning always renew. Given a duration, the command skips renewal if the existing certificate has more than that much time remaining. To leave the certificate alone until two weeks are left:

```bash
docker compose run --rm setup renew-cert --output dir:/path --renew-before=336h
```

The flag performs the comparison he was about to script, so the pipeline can call the command unconditionally.